New screens should carry forward the choices made on earlier ones, and one Claude marketplace plugin says it handles this in two ways: it learns what the user prefers, and it records the user's decisions in design documents that later screens build on. Both claims come from the listing for Subframe, a visual design tool for app screens and websites.